Tasks that a deal's closing checklist marked as post-closing carry forward into the integration workplan with their existing status. Each one is placed in either the Day 1 or the Day 30 phase. This handoff happens only if the deal folder holds a `closing-checklist.yaml` file, which Claude is told to check for during initialization of integration-management, the post-closing M&A tracker skill in the corporate-legal plugin of Anthropic's claude-for-legal repository.